**Checking a model's lifecycle stage and capabilities from Ruby**

A Ruby developer who wants to filter models by lifecycle stage, read a model's lifecycle stage fields, or see whether model capabilities include web search and code execution support needs the additions of 2026-10-07. They came in version 1.77.0 of the Anthropic Ruby SDK. The lifecycle fields and filter were added to the `/v1/models` endpoint, and model objects gained a field named `line` in that release too.